**Why do people write `select(.type == "text")` when reading Claude's answer with `jq`? Seems like extra typing.**

The filter is there because `content` in a Claude Messages API response is an array of blocks, each with a `type`, and only the blocks of type `text` hold the text you want. Filtering on the type finds them wherever they sit in the array. With the JSON reply stored in `$response`, there are two forms:

```bash
# Only the first text block
echo "$response" | jq -r 'first(.content[] | select(.type == "text")).text'

# Every text block
echo "$response" | jq -r '.content[] | select(.type == "text") | .text'
```

The `first(...)` version prints a single block, and the second version prints all text blocks.